**Q: Does everyone running an MCP tunnel in Claude Enterprise have to prepare a server certificate to spec? And if I do, what files do I hand over?**

The server certificate requirements apply only when you issue the server certificate yourself. If you aren't the one issuing it, that list of requirements doesn't apply to you.

When you do issue it, supply two files, `tls.crt` and `tls.key`, and make sure that both are PEM-encoded. The key must have no passphrase. The certificate also has to be signed directly by a certificate authority (CA) that is active on the MCP tunnel, meaning one that was added to the tunnel and isn't revoked or expired.